Resized dimensions on Claude's two resolution tiers differ for the same input. On the standard tier (models other than Claude 4.7 and later), 1920x1080 px and 3840x2160 px both become 1456x819 px at 1,560 visual tokens, and 2000x1500 px becomes 1269x952 px at 1,564. On the high-resolution tier (Claude 4.7 and later), 1920x1080 px stays whole at 2,691 tokens, 2000x1500 px stays whole at 3,888, and 3840x2160 px shrinks to 2576x1449 px at 4,784, the tier's maximum. A visual token is one 28×28-pixel patch.